**Q: How do I get the Terraform for the EFS Google Cloud bucket, and do I have to work out the command arguments myself?**

The Claude Console's **Connect storage** dialog supplies both. When setting up customer-owned storage for Enterprise Frontier Safeguards (EFS, in beta) on Google Cloud Storage, select **Terraform** in that dialog and enter your project's ID. This field takes the ID, whereas the earlier step took the project's number.

Download `customer-bucket-setup-gcs.tf` into an empty folder, and run the setup commands from inside that folder. The dialog displays the two `terraform` commands with your own values already filled in. Applying the file creates the bucket, its encryption key, custom roles and the grants to Anthropic's accounts.